# Code review: enabling fast mode in a Claude Desktop on 3P configuration

**Stated goal of the change:** in Claude Desktop on third-party (3P), let Code users turn on fast mode (significantly faster answers at the same quality, at a higher cost per token) for Claude Opus 5 and not for Claude Sonnet 5. The provider is the Claude API with an API key.

**Submitted JSON:**

```json
{
  "inferenceModels": ["claude-opus-5", "claude-sonnet-5"]
}
```

**Blocking: no model is marked.** Users on Claude Desktop 20.10192.0 or later get fast mode only for entries with `supportsFastMode` set to `true`. Turn the Opus entry into an object:

```json
{
  "inferenceModels": [
    { "name": "claude-opus-5", "supportsFastMode": true },
    "claude-sonnet-5"
  ]
}
```

**Blocking: confirm the organization's permission.** With an API key, the Claude Console organization that owns the key has to allow fast mode as well.

**Comment: future edits to the list.** If someone adds a second entry for Claude Opus 5, it needs the same flag. Otherwise fast mode becomes unavailable for both entries. An ID ending in `-YYYYMMDD`, a hyphen followed by a date, also can't offer fast mode.

**Comment: rollout reach.** Sessions that start through a corporate launcher can't turn fast mode on. Neither can devices configured by a Claude apps gateway, since the gateway provides their model list and can't mark models in it.

**Comment: reuse on Google Cloud.** Don't assume that this Claude Opus 5 entry carries over. On Google Cloud's Agent Platform the setting works for Claude Fable 5.2, with `inferenceVertexRegion` set to `global`, `us`, or `eu`.